Applying a trading multiple to a target company takes three operations in the initiating-coverage skill's valuation reference, from Anthropic's anthropics/financial-services repository. The target's metric times the selected multiple gives implied enterprise value (EV), subtracting net debt gives equity value, and dividing by shares outstanding gives the implied price per share. The reference's illustrative example uses next-twelve-months (NTM) EBITDA:

```
Target Company NTM EBITDA = $500M
Selected EV/EBITDA Multiple = 11.0x
Implied Enterprise Value = $500M × 11.0x = $5,500M

Less: Net Debt = $1,000M
Equity Value = $4,500M

Shares Outstanding = 100M
Implied Price Per Share = $45.00
```